# Worked example: a Python MCP server in a Claude directory plugin

A developer at an organization with Verified status is preparing a plugin for the Claude plugin directory. The plugin's MCP server is a Python script, `server.py`, that depends on PyPI packages. She commits a `uv.lock` that pins them and writes this `.mcp.json` entry. Only the server name and the script are hers to change, and the options stay in this order.

```json
{
  "mcpServers": {
    "my-server": {
      "command": "uv",
      "args": [
        "run",
        "--directory", "${CLAUDE_PLUGIN_ROOT}",
        "--project", "${CLAUDE_PLUGIN_ROOT}",
        "--frozen", "--isolated", "--no-dev", "--no-build", "--no-config", "--no-python-downloads",
        "${CLAUDE_PLUGIN_ROOT}/server.py"
      ]
    }
  }
}
```

`${CLAUDE_PLUGIN_ROOT}` is the variable that Claude Code sets to the plugin's installation directory. Passing it to `--directory` makes the server start in the plugin folder, which stops `uv` from picking up a Python interpreter or a file from whatever folder the user has open. Her server still needs to find the user's project, so it reads `CLAUDE_PROJECT_DIR`, an environment variable that Claude Code sets for the server.

Next she looks at the server's `env`. A draft of the entry set `PATH` and one variable beginning with `UV_`, and she deletes both. The lockfile form excludes `PATH` and any variable whose name starts with `NODE_`, `NPM_CONFIG_`, `BUN_`, `UV_`, or `PYTHON`, and the npm lockfile form has the same exclusion.

She does not expect this setup to skip human review. The directory holds a plugin that uses `uv run` with `--frozen` or `--locked`, just as it holds a launcher that runs an exactly pinned registry package, because a package's own dependencies resolve at install time. The finding is titled **Runs a pinned npx or uvx package**.